**Generic responses from Claude**

A generic response from Claude usually traces back to a prompt that carried too little context about the specific situation. The remedy is to supply details about your audience, your role or your constraints. "Write an email about the project delay" gives Claude little to work from. A stronger version reads: "Write an email to our enterprise client explaining that the software integration will be delayed by two weeks. They've been patient so far but this is the second delay. Keep it professional but apologetic."